**Worked example: building the Data problems table in morning-plant-pulse**

The morning-plant-pulse skill of the Claude for Manufacturing plugin joins a plant's exports and sorts mismatched keys into eight classes. Each class is routed before any row receives a number. Consider four findings.

**WO-88201 has three rows.** Two of them (509 and 480 good, both 07:00) collide at the tab's grain, which is work order, shift and production day. The third, 95 on the 23:00 shift, belongs to its own shift. The duplicate key (class 8) is therefore the two colliding rows, counted from the query. The report says both numbers, three rows and two colliding, and the figures block shows the filter. Class 8 goes in the numbered Data problems table and its count, alongside classes 1 (orphan), 2 (format drift), 3 (leading zeros), 4 (revision suffix) and 5 (case and whitespace).

**A date-window mismatch.** Class 7 goes to the coverage line in the freshness banner and is not a numbered row.

**A genuine one-sided record.** Class 6 appears only in "Checked, nothing wrong", a separate block after the table, with no number and no place in the count. If `contradicted_by` is set, it moves into the numbered table and count as "one-sided, contradicted by" the named record. The class comes from the record's own type and dates, never from a part number someone recognises.

**A `breakdown-diagnosis` downtime record lacking `safety_flagged`.** This record is blocked. It is listed first under "Blocked — safety status unknown" and held out of both downtime rankings, the totals and the pricing. MES and historian rows are untouched.

The stored day record mirrors this split: `data_problems_count` equals the table's count, and the blocked record sits outside every stored downtime figure.